For people and AI agents to work proactively toward a goal they hold in common, they need a body of knowledge they can all draw from. Such knowledge forms gradually when requests and results, like a recap of meeting decisions or a revised calendar, happen where every human and agent can see them. Claude Academy's "Why multiplayer AI matters" lesson attributes this build-up of team knowledge to multiplayer AI, in which humans and agents share a workspace and its context.